A price-comparison site creates a new Google Kubernetes Engine (GKE) Standard cluster with default options and installs `cma-sandboxes`, the Helm chart for running each Claude Managed Agents (beta) session in its own pod. Helm reports success. Then the agent's `curl` commands fail inside the sandbox, unable to look up any hostname.

The cause is a missing top-level `gke` setting in the chart's values file, `cma-values.yaml`. On a new Standard cluster with the default setup, nothing stops the install when the setting is absent, but name resolution in the sandboxes doesn't work.

Whether the setting is required depends on how the cluster handles DNS. Autopilot clusters require it, and new Standard clusters do by default. That default setup is kube-dns with NodeLocal DNSCache, so this team needs `gke: {dns: nodeLocalCache, kubeDnsUpstreamIP: <address>}`, filled in with the cluster IP of the `kube-dns-upstream` service.